Students put hundreds of questions a day to a university's course catalog bot, and every request carries the same large PDF re-encoded as base64.

The Files API removes the repetition. The developer uploads the catalog once, keeps the `id` that the upload returns, and references it as `file_id` in each Claude API request that uses the citations feature. In Python:

```python
import anthropic

client = anthropic.Anthropic()

def ask(file_id, question):
    return client.messages.create(
        model="claude-opus-5-6",
        max_tokens=1024,
        messages=[{
            "role": "user",
            "content": [
                {
                    "type": "document",
                    "source": {"type": "file", "file_id": file_id},
                    "title": "Course Catalog",
                    "citations": {"enabled": True},
                },
                {"type": "text", "text": question},
            ],
        }],
    )
```

This `file` source works for PDF and plain text documents. Files that are already plain text, such as .csv and .md, can be uploaded with an explicit `text/plain` content type. The `document` block does not support .docx or .xlsx; those are converted to plain text and included directly in the message content.